In a car-repair diagnostic chat, the backend prepends each new summary to the stored transcript and removes nothing, on the assumption that the server discards whatever the summary already covers.

The Claude API does not do that cleanup for on-demand compaction (beta `compact-2026-09-04`). Summarized messages that are sent again after the `compaction` block can go through with no error, so a successful response proves nothing here. The model receives the same material twice, first as summary and then verbatim. On a model with preserved thinking, which checks replayed thinking against the conversation before it, the thinking inside those re-sent messages and in the turns after them becomes invalid.

The backend has to trim the list itself. It should remember which messages went into the compaction request, drop exactly those from the front, keep no fragment of them, and send only the block plus what was appended afterward.